**Q: Our Shopify connector can see orders but can't read payouts. Is the whole Shopify part of the close blocked?**

Only part of it is affected. The month-end-prep skill in Anthropic's Small Business plugin covers the case where the payout read fails because the connector's scopes exclude Shopify Payments. The skill reconciles Shopify in two legs, orders to revenue and payouts to bank, and the orders-to-revenue leg still runs. The payout-to-bank leg has two possible outcomes: it uses the payout report that the owner exports from Shopify, or it is listed as not reconciled that month. The skill instructs Claude to say which of the two happened.